An internal organization is the separate organization where a company's own employees use Claude, when that company also offers Enterprise Frontier Safeguards (EFS) to its customers. Engineers and analysts who prompt Claude every day are typical users of it. The internal organization can get EFS, which is in beta, under the same EFS terms. A company with no customers on Claude skips this path and follows the standard setup of EFS on Claude Platform.